**True or false: four claims about Agent Skills on the Claude API**

Agent Skills are folders of instructions, scripts and resources used through the Messages API and its code execution tool. Anthropic provides pre-built Skills, and developers can upload custom ones.

**"Deleting a custom Skill leaves its older versions in place."** False. The versions are deleted along with the Skill. In the Python SDK, one call does both:

```python
import anthropic

client = anthropic.Anthropic()
client.skills.delete(skill_id="skill_01AbCdEfGhIjKlMnOpQrStUv")
```

Custom Skills are shared across a workspace, and every API key with access to that workspace is able to read, use and delete them.

**"Anthropic's pre-built Skills change over time."** True. New versions come out as updates are made, and their version strings follow a date format like `20251013`. A request that needs stability should state an exact version. Quote the value in JSON or YAML, since it is a string even though it looks numeric.

**"A 40 MB folder is acceptable if it zips down to 12 MB."** False. The 30 MB maximum for a custom Skill upload applies to the uncompressed total of all files combined.

**"Skills make sense only for companies."** False. Organizations do rely on them for brand formatting in documents, for notes and reports structured around company templates, and for their own analytical procedures. Individuals use them as well, for custom document templates, for specialized data pipelines, and for code generation or deployment conventions.